For a restaurant-inventory agent, a developer plans to let scripts call a supplier's API without the model seeing the real key. The design has the scripts handle a stand-in value while the platform substitutes the secret on outgoing requests. The same plan also puts the agent's tools on the restaurant group's own servers.

These two choices conflict. The substitution described is how environment variable credentials work in Claude Managed Agents (beta): the secret is stored in a vault, sandbox code sees a placeholder, and the real value is swapped in only in outgoing HTTPS requests to hosts the credential allows. Environment variable credentials are not available with self-hosted sandboxes.

The developer should settle this before building. If the supplier key must be handled as an environment variable credential, the agent needs a cloud environment, which is also the recommended choice unless tools must run on infrastructure the developer controls.